**Can I approve a tool call and add a note for the agent in the same request?**

*Our review UI sends the approval plus the reviewer's comment together. We're moving to a self-hosted Claude Managed Agents server, and I want to know whether this survives.*

For most sessions it won't. On a self-hosted server, each `user.tool_confirmation` event needs its own request. Sending one together with a message, a tool result, or another confirmation returns a `400` error. Your UI should send the confirmation alone and put the reviewer's comment in a separate request, and an "approve all" button needs one request per confirmation.

The exception is sessions with async tools, where this limit doesn't apply.